Claude Code's authentication to Microsoft Foundry comes in three methods, and you pick the one that best fits your security requirements. With an API key, you copy a key from the Microsoft Foundry portal into `ANTHROPIC_FOUNDRY_API_KEY`. With Microsoft Entra ID, Claude Code gets tokens through the Azure SDK default credential chain, for example from an `az login` session. With a bearer token, another process obtains a Microsoft Entra ID access token and you pass it in `ANTHROPIC_FOUNDRY_AUTH_TOKEN`.